On Monday morning, an operations analyst finds that an agent ran over the weekend. She wants to see what it did, and she would like to see it in the dashboards she already watches.

Claude Managed Agents keeps a record of every step an agent took, including the tool calls it made and what came back. The record exports over OpenTelemetry, so a team can send it to the monitoring tools it already uses and review agent activity alongside the rest of its systems.

Once her team sends the export to its monitoring tools, the analyst can read the agent's weekend tool calls and their results there. Anthropic lists "every session leaves a full record" as one of four security principles, which apply whether Anthropic hosts everything, the customer hosts just the sandbox, or the customer hosts the whole service.